**Routine refund requests, rare disputes**

Most messages reaching a Claude-based refund desk are straightforward, and a small share are contested cases that take more judgment. A cheaper model can drive the whole queue and ask for help only on the contested ones. If an inexpensive indicator, such as a dispute flag on the order, can trigger that request for help, the Claude advisor tool is a good match. Lacking any cheap trigger, recognizing difficulty falls to the driver model alone, which is the reason for caution.